**Q: Branch and commit naming for claude-cookbooks?**

Branches in anthropics/claude-cookbooks follow the pattern `<username>/<feature-description>`: your username, a slash, then a description of the feature. For commit messages, the Claude Cookbooks CLAUDE.md file specifies conventional commits and shows these four examples:

```
feat(scope): add new feature
fix(scope): fix bug
docs(scope): update documentation
style: lint/format
```

Each message opens with a type, then a colon and a short description. In the examples, `feat` marks a new feature, `fix` a bug fix, `docs` a documentation update, and `style` a lint or formatting change. The first three carry a scope in parentheses after the type, while the `style` example has none.